**Can one error parser cover my whole Claude Platform OAuth integration, or does the format change from step to step?**

You need two readers. When an error comes back through the browser, `auth.claude.com` adds four query parameters to your app's redirect URI: `error`, `error_description`, `state`, and `iss`. Your back-end calls fail differently. The pushed authorization request (PAR), token, and revocation endpoints normally reply with a JSON body containing `error` and `error_description`, and the revocation endpoint pairs that body with HTTP 400 for most refusals. Some responses from those three endpoints use another format that might not be JSON, so give the body reader a fallback based on the HTTP status. Claude Platform OAuth is a Beta Service, which means endpoints, parameters, and behavior can change.